**Thinking between tool calls without an opt-in**

When Claude Sonnet 5.6 works through a task with several tool calls, it can think between those calls through adaptive thinking, and this happens automatically. One line of older request code therefore has no job left to do. A Messages API integration arriving from Claude Haiku 4.5, Claude Sonnet 4.5 or Claude Sonnet 4 should delete the beta header `interleaved-thinking-2025-05-14` as part of its migration.